**Q: So my client got a 401 from an MCP server at `/mcp`, the header had no `resource_metadata`, and `/.well-known/oauth-protected-resource/mcp` turned up nothing. Is there anywhere else worth looking before I give up?**

Yes, try the root well-known URI next. The example discovery flow in the Model Context Protocol (MCP) specification, version 2026-07-28, follows a failed sub-path lookup with this request to the MCP server:

```http
GET /.well-known/oauth-protected-resource
```

A server can host its Protected Resource Metadata, the RFC 9728 document that locates its authorization servers, at the root instead of at the endpoint's path. If yours does, the response is resource metadata containing the authorization server URL. If the root metadata is also missing, the client aborts or uses pre-configured values.